The **Tunnels** list and the **Needs certificate** status cover two requirements for a Claude Enterprise connector that uses an MCP tunnel. First, the organization that owns the connector has to list the tunnel under **Tunnels** in claude.ai. Second, the tunnel needs a certificate: while its page shows **Needs certificate**, Claude sends it no requests. Check both when adding the connector fails or no tools appear.